**Network Egress (Red Team Access and Specialized Access)**

Network Egress is the outbound-traffic requirement for Red Team Access and Specialized Access in Anthropic's Cyber Verification Program. Wherever the model performs offensive or agentic work, outbound traffic must be limited to an allow-list that is enforced off the host, and the traffic must be logged. One exception exists: workstations used only for interactive prompting may rely on an on-host allow-list, provided the agentic work itself runs in a sandbox that cannot change that list.